Priya has written a Model Context Protocol (MCP) server that exposes her team's inventory lookups as tools. She tests it in no particular order: a few clicks here, a restart there, and nothing that protects against regressions. She wants a routine to follow.

The MCP Inspector, a testing tool with a command-line mode (CLI) and a web client, supports a recommended four-step loop:

1. Run the CLI with `--method initialize` to confirm that the server starts, handshakes and reports the expected capabilities.
2. Explore in the web client, using its schema-driven forms, rendered results and Protocol tab.
3. Test the edges: invalid inputs, missing required prompt arguments, concurrent calls and, for HTTP servers, both protocol eras (`legacy` and `modern`).
4. Return to the CLI and write a CI assertion by piping `--format json` output to `jq -e`, with `--stored-auth-only` set.